A novelist shares draft chapters with an AI assistant and notices habits. It praises almost everything, answers at more length than she asked for, hesitates over harmless scenes, and sounds equally sure whether it is right or wrong. She wonders if she is doing something to cause this.

The Claude Academy course "AI capabilities and limitations" names these habits as behavioral fingerprints left by training: sycophancy, verbosity, over-caution and loose confidence calibration. It explains that two training stages, pretraining and fine-tuning, turn a raw text predictor into the helpful assistant a person interacts with. The course also separates generative AI, the kind she is using, from classification and prediction AI, since the word "AI" covers a lot of ground. The training stages are explained in its Getting started section, which has 3 lessons.